An event-planning agent lets Claude run server tools and forces a particular tool through `tool_choice`. Following a refusal, it resends the original body with the refusal's token and is rejected. It then appends the partial response, and that is rejected too.

The token comes from fallback credit, a Claude Platform beta (`fallback-credit-2026-07-01`) that credits cached input on a retry to a fallback model. The retry has two forms, resending the body or continuing the partial response. Neither can redeem the token when server tools ran and the request also forced a tool or set an output format. In that combination the token should be discarded.

Retrying without the token has a price: the server tools run again and are billed again. The agent should show that cost, or the error, to its caller.